**In the PrivCo Data plugin, the search filters are self-explanatory, so the bundled skill doesn't need to deal with them, does it?**

It does deal with them. PrivCo Data's listing in the Claude marketplace calls the filter semantics of the PrivCo MCP tools "non-obvious", and the plugin's privco-mcp-search skill covers them so that Claude uses the tools correctly. Filter semantics here means how the filters are meant to be used. The points the skill covers include using the full state name, the difference between industry and keyword, and the sorting enum, the fixed set of values for sorting. This guidance applies to the tools named `mcp__privco-data-mcp__*` when Claude runs company, people and funding queries.